**Making your standards stick in Claude Cowork**

After refining a call themes brief in a Claude Cowork task, you can keep those refinements for later runs. Ask Cowork to capture the work as a skill or to update the existing one:

```
Make what we've done in this task so far into a skill, or edit the /call-summary skill with my feedback.
```

Afterward the skill applies your practices each time. Plugin skills like the Sales plugin's `/call-summary` are intended to be adapted this way.